`az aks update` with `--enable-oidc-issuer` and `--enable-workload-identity` turns on Entra Workload Identity for an Azure Kubernetes Service (AKS) cluster, the first step in letting its pods authenticate to the Claude API through Microsoft Entra ID. It also installs the `azure-workload-identity` mutating webhook, which needs manual deployment only on non-AKS clusters. Afterward, capture the cluster's OIDC issuer URL with `az aks show`.

```bash
az aks update \
  --resource-group <RESOURCE_GROUP> \
  --name <CLUSTER_NAME> \
  --enable-oidc-issuer \
  --enable-workload-identity

AKS_OIDC_ISSUER=$(az aks show \
  --resource-group <RESOURCE_GROUP> \
  --name <CLUSTER_NAME> \
  --query oidcIssuerProfile.issuerUrl -o tsv)
```